**Calendar-only access for the scheduling team**

An organization owner wants the scheduling clerks' Claude Desktop to see calendars and nothing else. He cleared `Mail.Read` on their group's card, yet Claude still reads their mail, because Microsoft Entra grants every permission approved for the application, requested or not.

To narrow a group's read access through the Microsoft 365 connector in Claude for Government, he needs a second application:

1. Register another Entra application and approve only the permissions the group should have.
2. On the group's **Microsoft 365** card, enter its **Client ID**, select only those permissions under **Access**, and save.
3. Look up the group's members to confirm they receive that card. Check anyone who also belongs to another group, since a higher-priority group's settings would apply to that person instead.
4. Have the members restart Claude Desktop and select **Connect** again.